The instrument-data-to-allotrope skill in Anthropic's bio-research plugin sets out what Claude should do if native parsing with the allotropy library fails on an instrument file:

1. Log the error for debugging.
2. Fall back to the flexible parser.
3. Report the reduced metadata completeness to the user.
4. Suggest exporting a different format from the instrument.

The flexible parser is the skill's Tier 2 option, which produces a simplified Allotrope Simple Model (ASM) structure.